**`register(on, options)` in a Claude Code mod**

`register(on, options)` is what a Claude Code mod's hooks module, its entry point, exports. The module is an ES module with one of these extensions: `.js`, `.mjs`, `.cjs`, `.jsx`, `.ts`, `.mts`, `.cts`, or `.tsx`. The second argument, `options`, holds the values of the `userConfig` fields that the plugin manifest declares, with defaults filled in.

```js
// hooks/register.js
export function register(on, options) {
  // options: values of the manifest's userConfig fields
}
```